Simone, a marketing lead, has fetched her claude.ai chats and picked some local sessions in Claude Desktop on third-party (3P). Before anything gets written, she wants to see the whole list of what's about to land on her machine.

**Review**, the third step of the **Import from Claude** wizard, gives her that check. It summarizes what will be added from the earlier steps, **Chats** and **Claude & Code**. When the summary looks right, Simone clicks **Import**, and the wizard copies everything into her local session store, the place where Claude Desktop on 3P keeps imported work. If one of the imported projects shares a name with a project she already has, a fourth step called **Duplicates** appears after the import.